`BetaManagedAgentsUserCustomToolResultEventParams` returns a custom tool's output to a Claude Managed Agents (beta) session from C#. `CustomToolUseID` is the ID of the call being answered, `Content` holds the output in a `BetaManagedAgentsTextBlock`, and `IsError` marks a failure. When the tool produced empty text, the pattern sends "(no output)" in its place.

```csharp
await client.Beta.Sessions.Events.Send(session.ID, new()
{
    Events = [new BetaManagedAgentsUserCustomToolResultEventParams
    {
        CustomToolUseID = call.ID,
        Content = [new BetaManagedAgentsTextBlock { Text = string.IsNullOrEmpty(text) ? "(no output)" : text }],
        IsError = failed,
    }],
});
```